**Dedicating a storage destination to one customer**

To dedicate a bucket to a single customer through the Claude Console, open the Data retention page and pick **Organization** at the top. In the dialog box, choose the customer's user profile together with the checkbox **Use this storage destination exclusively for one of your customers**. On reaching **Create in Google Cloud** or **Create in AWS**, pass the displayed material to the customer. The dialog box that holds these Enterprise Frontier Safeguards (EFS) steps on Claude Platform opens from **Connect storage**, found under **Storage destinations**.